**Retrieve a Message Batch on Claude Platform on AWS**

Claude Platform on AWS serves Retrieve a Message Batch (beta reference) at a regional host, `aws-external-anthropic.$AWS_REGION.api.aws`. The curl request is signed with AWS SigV4 through `--aws-sigv4`, takes the access key ID and secret in `--user`, and sends the session token and the workspace ID as headers.

```bash
curl https://aws-external-anthropic.$AWS_REGION.api.aws/v1/messages/batches/$MESSAGE_BATCH_ID \
    -H 'anthropic-version: 2026-10-21' \
    --aws-sigv4 "aws:amz:$AWS_REGION:aws-external-anthropic" \
    --user "$AWS_ACCESS_KEY_ID:$AWS_SECRET_ACCESS_KEY" \
    -H "x-amz-security-token: $AWS_SESSION_TOKEN" \
    -H "anthropic-workspace-id: $ANTHROPIC_AWS_WORKSPACE_ID"
```